The security team behind an online tutoring service gets an alert saying that one administrator made twelve changes to security sign-offs in the company's Claude organization. On inspection there were six, and the team's log store held each record twice.

A rule that counts Compliance API Activity Feed activities should deduplicate them by `id` first. This applies to any counting rule that a security information and event management (SIEM) system runs over Security posture activities, such as `org_security_control_attestation_updated`.

Anthropic's sample rule for bursts of attestation changes counts distinct `id` values instead of rows:

```sql
| where count(distinct id) >= 10
```

The line is pseudocode, and 10 is only an example threshold. With distinct counting, the tutoring team's six changes count as six.